**`deleteWebinarChatMessageById`**

`deleteWebinarChatMessageById` is the Zoom Meetings API operation that deletes a chat message in a live webinar. Its path starts with `/live_webinars/` rather than `/webinars/` and takes two parameters, the webinar's ID and the message's ID. The Zoom plugin in Anthropic's knowledge-work-plugins repository lists it under the Webinars tag, relative to the base URL `https://api.zoom.us/v2`.

```
DELETE /live_webinars/{webinarId}/chat/messages/{messageId}
```